A 403 status from whichever AWS provider Claude Code is using, and a 401 status specifically from Amazon Bedrock, both produce the same message in Claude Code: `AWS authentication failed`. A 401 from Claude Platform on AWS or the Mantle endpoint is handled separately and shows as `AWS credentials expired or invalid`. So the provider and the status code together determine which text you see. Releases prior to v2.1.273 used the `AWS authentication failed` wording only when `awsAuthRefresh` had been configured.